**My understanding is that Claude's seo-ai-visibility skill won't put a star rating in product schema unless there are actual reviews on that page. Correct?**

Yes. In the catalog refresh, the bulk product pass that the seo-ai-visibility skill of Anthropic's small-business plugin runs for stores, Claude is told to "only mark up what is true and visible." The instructions list what qualifies for product schema markup: price, availability, brand, SKU, and ratings that come from real reviews on the page. A rating therefore needs real reviews behind it, and those reviews have to be on the product page. If a furnace filter's page shows a price and a brand but carries no reviews, Claude can mark up the price and the brand and leaves the rating out.